A game studio's narrative designer, Tomás, built a long-running story assistant on the beta Claude Messages API. When older turns get summarized automatically, he wants the summary to keep character names and open plot threads, and he wants to see the result before the story moves on.

Both wishes are options of the `compact_20260112` edit, the entry in `context_management.edits` that compacts older context when its trigger threshold is reached. The optional `instructions` string supplies additional instructions for summarization. The optional boolean `pause_after_compaction` sets whether to pause after compaction and return the compaction block to the user. Tomás sets both in his `POST /v1/messages` body:

```json
{
  "context_management": {
    "edits": [
      {
        "type": "compact_20260112",
        "instructions": "Keep every character name and unresolved plot thread.",
        "pause_after_compaction": true
      }
    ]
  }
}
```

He sends no `trigger` here, so compaction starts at the default of 150000 input tokens.